Nadia's invoice importer asks Claude on Amazon Bedrock to reply in a fixed format, then picks the reply apart with regular expressions. The TypeScript parsing code keeps growing, and she wants an API feature aimed at the shape of the response.

The feature to look at is structured outputs. Anthropic's TypeScript Bedrock SDK, `@anthropic-ai/bedrock-sdk`, added support for the structured outputs beta in version 0.26.0, released on 2025-11-14. Her project is pinned at 0.25.0 (2025-09-17), the release just before it, so she has to update the package to 0.26.0 or later.

When she proposes the change to her team, Nadia should state the status accurately: what version 0.26.0 added was support for a beta. The SDK already had a `beta.messages.create()` method from earlier releases.